**What a Beta badge or a missing Connect tokens section means on a tunnel page**

You open the page for an existing MCP tunnel in claude.ai and notice that **Connect tokens** is absent, or you see **Beta token** or a badge reading **Beta**. One such sign is enough to classify it as a research preview tunnel. Leaving research preview has its own migration path in Claude Enterprise, named Upgrading from research preview, and reviewing it is the first thing to do.